Endpoint latency limits in Claude's OAuth client set how long a remote MCP server's OAuth endpoints have to answer. Claude gives the discovery, registration, and token endpoints 10 seconds to respond. Refresh requests get a longer window of 30 seconds. These limits apply to connectors used in claude.ai, Claude Desktop, Claude mobile, Claude Code, and Cowork, which all run on the same authentication infrastructure.